A security engineer's endpoint rules permit outbound SSH only from named programs, and `Claude.exe` has long been on that list. After an update, developers on Windows reported that their remote Code sessions would not connect.

In third-party (3P) deployments, Claude Desktop v4.16336.0 (2026-11-03) changed which program opens SSH connections from Windows over OpenSSH, which became the default. The connection now comes from `ssh.exe`, not `Claude.exe`, so a rule that names only `Claude.exe` leaves it blocked.

Wherever a firewall or endpoint rule allows SSH by program, she needs to allow `ssh.exe` too. The app doesn't work around the block: if `ssh.exe` starts but can't reach the network, the connection fails, and Claude Desktop's built-in SSH library does not step in.